**Do I really have to write my own cursor loop to go through all my Claude Managed Agents sessions?**

No. The Claude client SDKs include an auto-paginating iterator that follows `next_page`, the cursor for the next page of results, on your behalf. These forms walk every session in the beta Sessions API:

| Language | Code |
| --- | --- |
| Python | `for session in client.beta.sessions.list()` |
| TypeScript | `for await (const session of client.beta.sessions.list())` |
| Go | `client.Beta.Sessions.ListAutoPaging()` |
| Java | `client.beta().sessions().list().autoPager()` |
| C# | `(await client.Beta.Sessions.List()).Paginate()` |
| PHP | `$client->beta->sessions->list()->pagingEachItem()` |
| Ruby | `client.beta.sessions.list.auto_paging_each` |

In Python and TypeScript you loop directly over the `list()` call, while the other five languages use a dedicated method. The iterator travels forward only.